Model and effort level are two Claude settings to match to the complexity of a task, and both are changed in the model menu. For an investment memo, start with the default model. If the memo falls short, raise the effort level first, and switch to a more capable model only if the result still falls short. Quick jobs such as brainstorming or simple formatting go the other way: lower the effort level first, then try a less capable model if faster answers are still wanted.